A capability that an administrator blocked, such as Claude sending email, can reappear in a Microsoft Entra tenant, or may never have been fully blocked. A leftover can come from overlapping Microsoft Graph permissions, since a tenant's grant may hold more than the set currently requested, so the grant needs inspecting. A reappearance follows from repeating admin consent for the Microsoft 365 connector: that restores all requested permissions for work or school accounts, and the unwanted ones must be revoked again.